**Q: Am I right that I get to check where the signature boxes landed before the job-post-builder skill's DocuSign envelope goes anywhere?**

Yes. In the DocuSign flow of job-post-builder, a skill in Anthropic's Small Business plugin, Claude is told to place two fields on the offer letter, a Signature field and a Date Signed field. Both go on the candidate acceptance line at the bottom of the letter. Claude then saves the envelope as a draft and does not send it. At that point it is to hand you the draft link, ask you to review the signature placement, and ask you to confirm in the conversation when you are ready to send.